**`ToolChoice` (MCP)**

`ToolChoice` controls tool selection behavior for Model Context Protocol (MCP) sampling requests through one optional field, `mode`:

```ts
interface ToolChoice {
  mode?: "none" | "required" | "auto";
}
```

With `"auto"`, the default, the model decides whether to use tools. With `"required"`, the model MUST use at least one tool before completing. With `"none"`, the model MUST NOT use any tools. The interface is deprecated as of protocol version 2026-07-28 (SEP-2577) and remains in the specification for at least twelve months.